No paid subscription is needed to call up Claude from any app on a Mac. Someone on the Free plan gets that ability, as does anyone on Pro, Max, Ultra, Team or Enterprise, provided they use Claude Desktop on macOS (version 12 or later). The feature offered across all six of these plans is quick entry.